Samuel, a paralegal on Claude Pro, stored a long set of lease templates in a project so he wouldn't have to paste them again. He assumed that only the short questions he types would cost anything once he went past his plan's allowance.

The stored material counts as well. Documents kept in Claude project files count toward the context when they are used in conversations. Usage credits, the pay-as-you-go pricing that Pro, Max, and Ultra subscribers switch to after their included limits are used up, apply to all tokens processed, including project content. A one-line question that draws on those lease templates is therefore billed at standard API rates for the project content processed as well as for his own words. Project knowledge remains the recommended place for frequently referenced documents, in preference to re-uploading them.